The web server of a karaoke song-suggestion bot records the moment of every Claude API call, though not the token counts. Its developer wants to know how often prompt caching would hit, and her first script starts a clock at the first request and declares the entry dead one TTL (time-to-live) later. That undercounts, because each cache read refreshes the entry.

The TTL walk measures from the immediately previous request instead. Sort the timestamps, then score a hit for every gap that is <= the TTL:

```python
def ttl_walk_hits(timestamps, ttl):
    ts = sorted(timestamps)
    return sum(1 for prev, cur in zip(ts, ts[1:]) if cur - prev <= ttl)
```

This plain Python makes no API calls. A gap exactly equal to the TTL counts as a hit. The result is an estimate and is reported as one.